**Do I have to mark skill binaries as executable after every download on my self-hosted box?**

It depends on who does the downloading. Skills for Claude Managed Agents (beta) can contain executables that the agent runs directly, and the skill bundle records their executable permissions. The prebuilt workers, meaning the `ant` CLI worker and the SDK workers, preserve those recorded permissions as they extract the bundle into `<workdir>/skills/<name>/`. With one of them handling the session, no extra step is needed.

The responsibility shifts to you if your own code fetches the skills. In that setup, setting the executable permissions on the files is part of your download step.